**The approver signed out before the code was exchanged**

A person approves your app through the Claude Platform OAuth beta and signs out before your back end trades the authorization code for tokens. The token endpoint rejects the exchange. It also rejects an expired or already used code, a repeat approval with identical scopes when the customer's connection holds a refresh token, and a code sent with a `code_verifier` or `redirect_uri` that doesn't match. After such a mismatch the code is used up. Each case returns `invalid_grant`, an error that can also come back from a refresh.